**`resumption.token`**

`token` is an optional string field of the `enabled` form of the `resumption` parameter in the beta Messages API. It carries the token found in `stop_details.resumption` of the response that the new request continues, which is how a turn paused at a limit is picked up again. One case differs: after a refusal, the token is for another model.

```json
"resumption": {"type": "enabled", "token": "<token from stop_details.resumption>"}
```